**Q: Our Python Agent SDK wrapper treats `subtype == "success"` as "everything went fine." A colleague says that's a bug. Is it?**

Your colleague is right. On a `ResultMessage`, the final message from `claude-agent-sdk`, `is_error` is always `True` for the `error_*` subtypes, but it can also be `True` when `subtype` is `"success"`. That happens in three cases, which `stop_reason` distinguishes: `"refusal"` (the model declined), `"tool_deferred_unavailable"` (a deferred tool was gone when you resumed the session), or any other value (Claude Code reported an error, such as an API error, in place of a model response).

```python
def classify(message):  # message is a ResultMessage
    if message.subtype != "success":
        return message.subtype
    if not message.is_error:
        return "ok"
    if message.stop_reason in ("refusal", "tool_deferred_unavailable"):
        return message.stop_reason
    return "reported_error"
```